Developers deciding between a cloud sandbox and a self-hosted sandbox for Claude Managed Agents should know that the choice affects skills stored in GitHub. A self-hosted sandbox has no support for GitHub repository resources. Loading skills from a repository's `.claude/skills` directory therefore calls for a cloud sandbox, which is where the beta's repository skill discovery runs.